**Should an append-only tool loop report its leftover tokens?**

It should not. If each request to the Claude API contains the whole uncompacted history, with new assistant messages and tool results simply added at the end, the server keeps the token countdown by itself. The client sets the advisory allowance through `total` in `task_budget` and omits `remaining`. That optional field is meant for clients whose own code compacts or rewrites earlier messages between requests. Task budgets are in beta, and requests include the `task-budgets-2026-03-13` header.